**Connecting Claude to an MCP server missing from the directory**

When the service you need doesn't appear in Claude's Connectors Directory, you can still connect its Model Context Protocol (MCP) server. What you have in hand decides the route. With the URL of a remote server, you add that address to Claude, and the result is called a custom connector. To have the server run locally on your machine, you use Claude Desktop and install it as a desktop extension.